**AccessDenied on a Claude Tag federated AWS role**

`AccessDenied` in CloudTrail, on an `AssumeRoleWithWebIdentity` event from Claude Tag's federated agent access, directs you to the role's trust policy. Confirm that:

- Condition keys start with `identity.anthropic.com/agents:`.
- The `aud` condition is `StringEquals` on `sts.amazonaws.com`.
- The `sub` condition is `StringEquals` on the agent's full subject, or `StringLike` on `wimse://identity.anthropic.com/org/<your organization ID>/agent/*`.

Before adding a full subject, verify that it begins with your **Subject prefix**, `wimse://identity.anthropic.com/org/<your organization ID>/agent/`. A role that was deleted or renamed produces the same error code.